The study/revision guide option in Claude Academy's AI Fluency for Educators course has the educator describe how students typically study, which study aids have worked well or poorly, and whether the guide is for independent study or guided review. Working with the AI, the educator identifies key concepts students must master, develops self-check questions at varying difficulty levels, asks for anticipated misconceptions, and creates connections to other course topics. The final check covers answer-key accuracy, alignment with assessments, accessibility, clarity and needed citations.